To see estimated Claude Code spend broken down by user and by model on a Claude for Teams or Enterprise plan, open org analytics and use the spend report, which refreshes daily and offers CSV export. If the report is missing on a Team plan or a seat-based Enterprise plan (the kind with Standard and Premium seats), an Owner has to turn on usage credits first. For those plans, what the report measures is usage-credit spend.